**"Revoke permission" for Claude's Microsoft 365 connector**

"Revoke permission" removes one Microsoft Graph permission from the connector's default authorized scopes, limiting which types of resources it can access. It requires Microsoft Entra admin access.

1. At entra.microsoft.com, select "Enterprise Applications."
2. Remove the application type filter next to the search box.
3. Open "M365 MCP Server for Claude," then Permissions.
4. On the Admin consent tab, select a Microsoft Graph permission and click "…".
5. Choose "Revoke permission" and confirm with "Yes, revoke."

Some permissions overlap, so access can remain afterward. Files.Read.All, for instance, also covers files stored in SharePoint.